# Worked example: a greeting tool in the Claude Agent SDK for Python

The aim is to let Claude greet a person by calling a Python function. In the Claude Agent SDK for Python, such a function is a custom tool: Claude is offered it and invokes it as needed. Custom tools are implemented as in-process SDK MCP servers, which run directly within the Python application, so the separate process of a regular MCP server is not needed.

```python
import anyio
from claude_agent_sdk import tool, create_sdk_mcp_server, ClaudeAgentOptions, ClaudeSDKClient

@tool("greet", "Greet a user", {"name": str})
async def greet_user(args):
    return {
        "content": [
            {"type": "text", "text": f"Hello, {args['name']}!"}
        ]
    }

server = create_sdk_mcp_server(
    name="my-tools",
    version="1.0.0",
    tools=[greet_user]
)

options = ClaudeAgentOptions(
    mcp_servers={"tools": server},
    allowed_tools=["mcp__tools__greet"]
)

async def main():
    async with ClaudeSDKClient(options=options) as client:
        await client.query("Greet Alice")
        async for msg in client.receive_response():
            print(msg)

anyio.run(main)
```

**Definition.** The `@tool` decorator receives three things: the name `greet`, a description, and the input schema `{"name": str}`. The async function reads its input from `args` and returns a dict whose `content` list holds a text item.

**Registration.** `create_sdk_mcp_server` wraps the function in a server, which is stored in `mcp_servers` under the key `tools`. The string `mcp__tools__greet` joins that key with the tool's name. Neither the server name `my-tools` nor the function name `greet_user` appears in it. Listing the string in `allowed_tools` pre-approves the tool so that it runs with no permission prompt, and it does not control whether the tool is available.

**Conversation.** `ClaudeSDKClient` is opened with `async with`, the prompt goes out through `await client.query(...)`, and the reply is read by iterating over `client.receive_response()`.